Tomás runs Claude Code non-interactively inside a build pipeline. When a job times out, the pipeline sends the process SIGTERM, the standard signal asking a program to stop. Looking at stopped runs from an older version, he finds an interrupted turn and tool denials that nobody actually issued, and he has written a script to filter them out.

That filter is unnecessary from Claude Code 2.1.236 onward. The release of August 19, 2026 changed SIGTERM handling in print/SDK mode so that it no longer recorded an interrupted turn or synthetic tool denials before exiting.

Two things stayed the same. Running commands are still terminated, so work in progress does not continue after the signal. The process also still exits with code 143, so Tomás can keep the pipeline step that checks for 143 to recognize a stopped run.